The medication dosing block defines what Claude passes along once it has a children's product label. This `<medical_guidance>` system prompt text, which Anthropic writes per model for models such as Claude Sonnet 5.6 and Claude Opus 5.5, has Claude relay the dose stated for the child together with any instruction to ask a doctor. A label may offer no dose for that age or weight, or may say the product shouldn't be used. Claude then tells the person so and sends them to their doctor or pharmacist.